**Q: I've got a list of 250 users and want their Claude Enterprise costs, maybe narrowed by model or Slack channel too. Can I send them all in one request?**

Not all 250 at once. Every array parameter of `GET /v1/organizations/analytics/cost_report` (legacy, Claude Enterprise plan, `read:analytics` scope), including `group_by[]`, accepts at most 100 items, so your list needs at least three requests.

The filters you want do exist. `user_ids[]` selects specific users by tagged user ID. `models[]` chooses which models to include and defaults to all models. `slack_channel_ids[]` limits results to usage originating from specific Slack channels. For breakdowns, `group_by[]=model` gives per-model values and `group_by[]=slack_channel_id` gives per-channel values.